Cross-session messaging is the Claude Code feature through which Claude delivers a message from one of your sessions to another. It applies to sessions that you run yourself and that need each other's findings in the middle of a task. As an example, a session that has just made a change can warn a second session that the change breaks what the second one is building on.